**Saving into a single folder without opening the whole machine**

You may want Claude Science to write to just one folder on your Linux machine, connected with remote control, without giving every chat write access. Instruct Claude to request that folder alone and approve it; the access holds until that chat ends. Edits and deletions there can't be undone, and a file left behind could later run as you outside the sandbox. When the folder is riskier, for example because it contains programs, you get an explanation of the risk and a second request. This is the one-folder-in-one-chat option.